`TryPickStart`, `TryPickDelta` and `TryPickStop` are methods of `RawMessageStreamEvent`, the type that represents one event of a streamed response in the Claude API C# SDK. They pick out the start, delta and stop events that have no `ContentBlock` in their name. None of the three contains `Message` or `Raw`, because the naming convention drops that prefix. Their counterparts for content blocks are spelled with `ContentBlock`, as in `TryPickContentBlockDelta`.